**Memory** in unified Claude (chat and Claude Cowork sharing one conversation) carries from chats into tasks: Claude draws on memory from your chats when it works on tasks for you. There is one boundary. Memory that came from Cowork tasks that ran only on your computer remains with those tasks, so you shouldn't expect it to show up in other conversations.